Two of the three Claude models used by a farm-equipment manual Q&A service passed a pre-launch check on Amazon Bedrock. The third was found, but its list of permitted settings doesn't include the one that stores nothing. A teammate suggests switching anyway and watching what happens.

Don't switch. The list is `allowed_modes`, returned by the `bedrock-mantle` request "Check a model's effective mode and allowed modes" in AWS's data retention guide. In the setup for offering zero data retention (ZDR) to end customers, a model whose `allowed_modes` lacks `none` means the account's retention mode stays as it is. The next move is contacting the Anthropic account team.

The mode `none` makes Amazon Bedrock block any model that would store requests or responses, which is why the check comes first. Trying it out with a test request is the method only for models that the check didn't find.